To explain an uneven bill, an engineer on a home-energy dashboard sketches one conversation and asks which parts the model actually receives. The assistant runs on Claude Haiku 4.5, which by default keeps only the thinking of the turn in progress. Thinking blocks carry Claude's reasoning, and prompt caching stores the content before a cache breakpoint. The app sends:

```text
User:      How much power did I use yesterday?
Assistant: [thinking 1] [tool_use]
User:      [tool_result, cache breakpoint]
Assistant: [thinking 2] [text]
User:      [text, cache breakpoint]
```

Because the last user message is text rather than a tool result, the Claude API processes this instead:

```text
User:      How much power did I use yesterday?
Assistant: [tool_use]
User:      [tool_result, cache breakpoint]
Assistant: [text]
User:      [text, cache breakpoint]
```

Both thinking blocks are gone, and the cached messages miss from where `[thinking 1]` stood. The two removed blocks are not billed.